SSE, short for Server-Sent Events, is a Model Context Protocol (MCP) server type that a Claude Code plugin configures with `"type": "sse"` and a `url`. It needs no local installation. According to the plugin-dev mcp-integration skill it is best for cloud services, including official hosted MCP servers such as Asana and GitHub. OAuth flows are handled automatically, the user is prompted on first use, and Claude Code manages the tokens.

```json
{
  "hosted-service": {
    "type": "sse",
    "url": "https://mcp.example.com/sse"
  }
}
```